**Q: Our IT lead mentioned "Claude Desktop 3P." Is that a separate app, and how many seats do we have to buy?**

You buy no seats. "3P" stands for third-party, and Claude Desktop on third-party is a deployment mode of Claude Desktop. In this mode, every model inference request is routed through a provider that your organization configures. There is no seat licensing. Pricing is token-based consumption, so you pay for the tokens your people use, and your cloud provider sends the bill. For budgeting, estimate how many tokens the team will consume instead of counting licenses per employee.